In a cybersecurity training lab, an agent runs a few server tools to prepare an exercise, gets refused, and is retried on another Claude model with the refusal's credit token. The developer's cost tracker marks the whole first attempt as refunded, and its totals no longer match the invoice.

The tracker overstates what fallback credit does. This Claude Platform beta (`fallback-credit-2026-07-01`) changes one thing: on the retry, tokens that the refused request read from its cache are billed at the fallback model's cache read price instead of its write price. It gives no refund for the refusal, and none for server tools that ran before the refusal. Those tool charges stay in the tracker. Whether the refusal itself is billed is covered by the Refusals and fallback pricing documentation, which says which refusals are charged.